**Checking the result of the offline package replacement**

The result check is the last step in replacing the standard Claude Desktop on third-party (3P) package with the offline package on Windows. Users receive the app after their next Windows sign-in. A user who lacks administrator rights and has used Claude Desktop before signs in, then confirms that a conversation starts, a task starts, and earlier conversations are listed. If any of these fails, the administrator contacts their Anthropic representative.